**The `model` object travels as one unit**

An agent in Claude Managed Agents (beta) stores its model as an object rather than a bare name. Alongside `id`, the object can carry `effort`, the effort level at which the model runs, and `inference_geo`, a pin on the geography that serves model requests. When a session is created with `type: "agent_with_overrides"` and a `model` value, that value takes the place of the whole object. Three consequences follow.

First, the agent's `effort` does not survive. The session falls back to the default effort level of the model named in the override, unless the override's own `model` object sets `effort`. A level that the model doesn't support is rejected with a 400 error.

Second, the geo pin is set or cleared by the same replacement. Leave `inference_geo` out and any pin on the agent is dropped for this session, whose requests then follow the workspace's `default_inference_geo`. Include it and the session is pinned, with the value validated against the workspace's `allowed_inference_geos` at creation time.

Third, changing only the geography still means restating the model `id`. In the Python SDK, with `client`, `agent` and `environment` already defined:

```python
session = client.beta.sessions.create(
    agent={
        "type": "agent_with_overrides",
        "id": agent.id,
        "model": {"id": "claude-opus-5-6", "inference_geo": "us"},
    },
    environment_id=environment.id,
)
print(f"Inference geo: {session.agent.model.inference_geo}")
```

This session's requests to `claude-opus-5-6` are served by US inference, and the response echoes the pin.

Replacement is allowed, but removal is not. A session always needs a model, so `model` set to `null` returns HTTP 400 with the error `agent_model_required`. To keep the agent's model together with its effort and geo pin, omit `model` entirely.